An `mcp_toolset` entry in `tools` covers the one server named in its `mcp_server_name`. With the MCP connector (beta) of the Claude Messages API, a single request can reach several remote Model Context Protocol (MCP) servers, provided each is listed in `mcp_servers` and each gets a toolset of its own. The relevant request fields for two servers look like this:

```json
{
  "mcp_servers": [
    { "type": "url", "url": "https://mcp.example1.com/sse", "name": "mcp-server-1", "authorization_token": "TOKEN1" },
    { "type": "url", "url": "https://mcp.example2.com/sse", "name": "mcp-server-2", "authorization_token": "TOKEN2" }
  ],
  "tools": [
    { "type": "mcp_toolset", "mcp_server_name": "mcp-server-1" },
    { "type": "mcp_toolset", "mcp_server_name": "mcp-server-2" }
  ]
}
```